**I assumed every MCP resource comes back as JSON, so my client runs a JSON parser on all of them. Is that right?**

That assumption is wrong. Resources in MCP (Model Context Protocol), the data a server exposes for direct use in prompts, can return different types of content. An MCP client therefore needs to look at the resource's MIME type and parse the content to match. In a Python client, the value is available as `resource.mimeType`.

There are two main cases to handle. A JSON resource, marked `application/json`, needs parsing. A plain text resource can be returned as-is, with no parsing step. A document's text served as `text/plain` falls into the second group, so check the MIME type before calling a JSON parser.